One additional consultation out of 20 problems was the largest difference that prompting made when Anthropic counted how often Claude Sonnet 5.5 turned to a Claude Opus 5.5 advisor. It appeared at `xhigh` effort, where the count went from 3 to 4. At `high`, the default for Sonnet 5.5, the count was zero either way. The text being switched on and off was the advisor tool documentation's suggested system prompt for coding tasks. Two effort levels crossed with that switch gave four configurations, all run on SWE-bench Pro problems on September 24, 2026.